**Our auditor has to check the Access Transparency logs of three subsidiaries next month. Should each subsidiary issue its own API key for that?**

That isn't necessary if the subsidiaries are enrolled child organizations of your parent organization. A key from the parent organization can read the transparency log of any enrolled child: pass the `organization_id` parameter to select the child whose log you want. The transparency log, which is in beta, is the append-only, signed record of Access Transparency events, and it is read through the Compliance API with the key and scope used for the Activity Feed. One parent key therefore covers all three subsidiaries. The auditor should still verify each child separately, with separate state, because every child has a log of its own.